Jonas, a graduate student who uses Claude without paying, added it to his university Outlook mailbox. The install went through, but signing in stalls: a code sits in the side pane, and the browser page talks about plans instead of letting him in.

This is how Claude for Outlook behaves with a Free Claude account. The add-in is not available on the Free plan, so a Free user can install it but cannot finish signing in. After Jonas selects "Connect" on the page that opens in his browser, the page says which plans include the add-in and links to the upgrade page. Meanwhile, the Claude pane in Outlook keeps showing his sign-in code until it expires.

The plans that include it are Pro, Max, Team, and Enterprise. Jonas can upgrade and sign in again, or skip the upgrade if he also belongs to a Team or Enterprise organization.